**Question:** Compliance API off, then on again. What happens to the old events?

**Answer:** They stay. Turning Anthropic's Compliance API off doesn't delete any event that was recorded before the switch, and recording resumes once it's turned back on. What you lose is the stretch in between: activity that wasn't recorded while the Compliance API was off can't be recovered later. Picture an organization that disables it on a Monday and re-enables it on a Friday. Everything captured before Monday is kept, Friday's activity is recorded again from the moment it's re-enabled, and ordinary activity in between is missing. The setting change itself and Access Transparency events are recorded even while it's off.